Last year, a municipal permit office's developer measured the prompts for its application sorter on Claude Haiku 4.5 and wrote the results into a budget request. The sorter is now headed to Claude Haiku 5.5, and the finance clerk asks whether the old figures can be resubmitted.

They can't. Claude Haiku 5.5's newer tokenizer turns the same text into roughly 30 percent more tokens, and because the increase varies with content, the old measurements don't transfer. Three steps follow:

1. Recount the prompts on Claude Haiku 5.5.
2. Revisit `max_tokens`, the output limit. Existing values remain valid, but thinking tokens count toward it, so a small limit can stop after a `thinking` block and before any text.
3. Rebuild the cost estimate from the new counts.